**A gap in `check-gateway` that sessions share**

`cma-server check-gateway` sends an MCP gateway valid and invalid agent tokens, the short-lived JWTs that a self-hosted Claude Managed Agents server signs for its agents. Its result doesn't show whether the receiver rejects a vault credential that arrives without an agent token. Running a Managed Agents session doesn't show it either. The person to ask is the owner of the receiving MCP server or gateway, who should confirm that such requests are rejected.